Suppose an MCP server must rename or retype a payload field of an event type that clients already subscribe to. Editing the schema in place would break those subscriptions' contract. SEP-3415 (2026-10-05, Final), which defines Events for Model Context Protocol revision `2026-07-28` onward, recommends (SHOULD) leaving the old type running during a migration period, serving the changed version beside it, and dropping the old one afterward. The changed version is published under a new event name.